# Sorting exercise: which prefix does each path get?

Claude Models on Google Cloud (Anthropic managed) serves Claude API endpoints from `claude.googleapis.com` instead of `https://api.anthropic.com`. A full URL is a prefix that ends in `invoke`, followed by the ordinary Claude API path. Two prefixes exist:

```text
A: https://claude.googleapis.com/v1/projects/{project}/locations/global/workspaces/{workspace}/invoke
B: https://claude.googleapis.com/v1/projects/{project}/locations/global/claudeOrganization/invoke
```

Assign A or B to each item, then answer the two follow-ups.

1. `/v1/messages`
2. A route under `/v1/user_profiles`
3. A route under `/v1/organizations/`
4. A route under `/v1/compliance/`
5. Once the URL for item 1 is right, does the body need rewriting?
6. Where does a shell session get the credential?

**Answers**

1. A. The Messages API lives at `.../invoke/v1/messages` under the prefix that names the workspace.
2. B. User profile routes take no workspace ID.
3. B. Organization-level routes take none either.
4. B. This is the third and last group that uses `claudeOrganization` in place of the workspace segment.
5. No. The body, the response, streaming, and the `anthropic-version` and `anthropic-beta` headers behave as they do on the Claude API. Size is the exception: Messages and Token Counting requests face a lower limit on this offering.
6. From Application Default Credentials. With the gcloud CLI installed, `gcloud auth application-default print-access-token` prints an access token for the `Authorization: Bearer` header. The token is short-lived, which is why you generate a new one when needed instead of storing it.